"Problem found in your files: scan_did_not_finish." That line appeared in a review panel for a bakery chain's allergen-label plugin, and the authors searched their files for a flaw that nobody had reported.

The panel printed `reason` from the Plugins API `content_scan` object without looking at `status`. The content scan uses `reason` differently depending on the status. When `status` is `errored`, the object has no `assessment`, and `reason` explains why the scan produced no result. It is not a concern about the plugin's content. A scan that is `completed` with `fail` is the case where `reason` names the main concern.

Reading `status` first fixes the label, as in this Python excerpt:

```python
if content_scan["status"] == "errored":
    label = f"Scan error: {content_scan['reason']}"
```

Here `content_scan` is assumed to be an object. A version that was not scanned can read `content_scan: null`.